Jonas sent his Python agent one prompt, yet his list of saved restore IDs holds a dozen entries. His code stores the UUID of every `UserMessage` it sees.

With file checkpointing in the Python Claude Agent SDK, only a prompt that starts a turn is a checkpoint, meaning a point that files can be rewound to. User messages that carry tool results have a UUID too, but it isn't a checkpoint. The filter must also require `tool_use_result` and `parent_tool_use_id` to be `None`:

```python
async for message in client.receive_response():
    if (
        isinstance(message, UserMessage)
        and message.uuid
        and message.tool_use_result is None
        and message.parent_tool_use_id is None
    ):
        safe_checkpoint = message.uuid
```

The `client` is a `ClaudeSDKClient` whose options include `enable_file_checkpointing=True` and `extra_args={"replay-user-messages": None}`. The second option is required to get user message UUIDs in the stream.